**Why a token-budget check returns a signature error**

An agent loop on Claude Opus 5.5 measures each request's size before sending it. After the loop re-renders its system prompt mid-conversation, that measuring step fails with a 400 reading "Invalid `signature` in `thinking` block". Claude Opus 5.5 has preserved thinking, which binds each thinking block to the conversation preceding it, and the request uses `prefix_mismatch_behavior` `"error"`. The Claude API runs that conversation check on token counts too, so the loop meets the failure at its first stop, `/v1/messages/count_tokens`, before it reaches `/v1/messages`.